**Zoom Windows SDK v6.7.2.26830: required method counts**

Zoom Windows SDK v6.7.2.26830 requires a set number of methods for three interfaces, according to the Zoom plugin's build-errors guide in Anthropic's knowledge-work-plugins repository. `IMeetingServiceEvent` needs 9 methods, made up of 8 plus 1 WIN32-specific method. `IAuthServiceEvent` needs 6, made up of 5 plus 1 WIN32-specific method. `IZoomSDKRendererDelegate` needs 3. These counts apply to that version, and the guide notes that other SDK versions may require different methods.